Unpacking a new release into a fresh folder, the developer of a veterinary clinic's appointment-reminder agent copies over the familiar config files and notices one directory left behind. A plain copy of it is refused because root owns it. The agent runs under Docker Compose.

In self-hosted Claude Managed Agents, that `agent-identity` directory holds the key that signs agent tokens. Deployments using agent identity on Docker Compose have two extra tasks at every upgrade.

First, the directory is copied to the new Compose directory with `cp -a`. Since root owns it here, the developer puts `sudo` in front of the command.

Second, the `volumes:` edit made earlier for agent identity is repeated in the new release's `docker-compose.yml`. Copying the directory doesn't cover this step, so both go on the upgrade checklist, to be done while the old release is still running.